**Phase 2 (Interview) of the On-Call Kit**

Interview is the setup phase of Anthropic's On-Call Kit (anthropics/oncall-kit) in which Claude asks about 15 minutes of questions that only a human can answer. The topics are paging thresholds (with suggested values mined from alert history), severity norms, routing, deploy windows, escalation owners, escalation timeout and fallback, and alert-rule install mode. The output is a completed `ONCALL.md`, the team's on-call policy file, and the gate is a human signing off that policy.